**`EnterWorktree` and a worktree's deny rules**

`EnterWorktree`, which Claude uses to enter a git worktree in Claude Code, was changed in version 2.1.361 (January 6, 2027). It began applying the worktree's `permissions.deny` rules on entry and naming those rules, all except the edit rules. Windows users should note one consequence: a Bash deny in the worktree's rules turns PowerShell off.